To learn which agent and model a Managed Agents thread uses, retrieve the thread with Get Session Thread in the Claude API beta. In the example response, the agent is named `Researcher`, has an `id` beginning with `agent_`, and uses model `claude-opus-5-5`, with `effort`, `inference_geo` and `speed` listed beside the model `id`. Its `description`, `system` prompt, `execution_identity`, `mcp_servers`, `skills`, `tools`, `type` and `version` appear as well. All of this sits in the thread's `agent` field.